Managed Agents and the Messages API differ on whether Claude's thinking can be turned off. In Managed Agents it can't: thinking is always on, and effort on the agent's model is the setting to lower instead. In the Messages API it can, on select models, by calling `/v1/messages` with `thinking` and giving `thinking.type` a value that the chosen model accepts.